"Why am I writing this loop myself?" asks a developer whose PHP library-catalogue assistant lets Claude look up books and check which branch holds a copy. Her code sends a request, spots Claude's tool call, runs the lookup, sends the result back and repeats.

The Anthropic PHP SDK (`anthropic-ai/sdk`) offers a tool runner, a helper that stands in for that manual tool loop. It is a beta feature, reached through the client's beta namespace as `$client->beta->messages->toolRunner()`.

Whether she can adopt it depends on the client class. Through at least SDK version 1.22.0, `MantleClient` (the Amazon Bedrock client) and `Foundry\Client` (the Microsoft Foundry client) have no `->beta`, so the runner cannot be reached from them. With the standard `Anthropic\Client` she can switch to the runner. If the library system calls Claude through Bedrock or Foundry, her manual loop stays.